"So Cloudflare sees our lesson drafts?" asks a colleague of the developer who is wiring a language-learning app's internal curriculum tools to Claude.

The connection is an MCP tunnel on Claude Platform, a research preview on the Claude API for reaching private Model Context Protocol (MCP) servers. Its transport does run on Cloudflare's network, but Cloudflare cannot read request or response payloads. The proxy, Anthropic's routing component inside the company's network, terminates the inner TLS layer with a certificate that only the company holds. Anthropic also does not connect to a tunnel until a CA certificate is registered, so payloads are always encrypted when crossing Cloudflare's network.

Cloudflare does receive connection metadata: the egress IP address and a fingerprint of the host running cloudflared (its connector), connection timing and byte-volume, and the tunnel's assigned `*.tunnel.anthropic.com` subdomain.